A publisher's editor is checking a book chapter that quotes public records. For every passage he must know where it came from, on what terms it was released, and whether the wording is the government's own or someone's write-up. Twinkle Hub, a government open data service in the Claude marketplace, makes two commitments that bear on this. Its listing says, "Every response states its source and licence." It also says that content Twinkle Hub generates itself is labelled and never presented as an official record. The editor can read the stated origin and licence on each response, and he can use the label to separate Twinkle Hub's own generated content from the official material before deciding what to quote.